Mei is building a nightly script around Claude Code's non-interactive mode, `claude -p`, and has three annoyances. Her follow-up call needs to build on what the first call discussed, her task needs tools approved in advance, and the next step in her script wants output it can parse.

Each annoyance matches one of the options most often paired with the `-p` flag in Claude Code. `--continue` continues a conversation, so the follow-up builds on the earlier exchange. `--allowedTools` auto-approves the tools she names. `--output-format` produces structured output for the program that consumes the result.

For the approval problem, a call looks like this:

```bash
claude -p "Find and fix the bug in auth.py" --allowedTools "Read,Edit,Bash"
```

Mei adds `--continue` to her follow-up call and `--output-format` to the call whose result gets parsed.